When a one-click email action in Anthropic's email-agent demo needs a dropdown of fixed choices, the parameter gets an `enum` list; when it needs a fallback value, it gets a `default`. Both are optional additions to the `type` (string, number or boolean) and `description` that each parameter carries inside `properties`. Mandatory parameters are listed in `required`, and the whole structure has `type: "object"`. The action-creator skill in the claude-agent-sdk-demos repository defines this JSON Schema under the template key `parameterSchema`.

```typescript
parameterSchema: {
  type: "object",
  properties: {
    priority: {
      type: "string",
      description: "Priority level",
      enum: ["P0 - Critical", "P1 - High", "P2 - Medium", "P3 - Low"]
    }
  },
  required: ["priority"]
}
```